**Q: Is there anything in the Claude marketplace for someone handling a civil lawsuit without a lawyer?**

Yes. Courtroom5 is listed in the Claude marketplace on claude.com as a plugin, and its listing carries an "Add to Claude" button for adding it. The listing sums up the plugin in one line: "Civil legal guidance for self-represented litigants." A self-represented litigant is a person who appears in court without an attorney. Courtroom5 supplies three tools for those people: `case_intake_assessment`, `deadline_calculator` and `next_step_guidance`. According to the listing, the tools are jurisdiction-aware and cover serious civil matters across all 50 US states. The stated scope is civil cases.